The "thumbs down" button on a Claude response opens Anthropic's reporting tool. Clicking it begins the process of reporting that content to Anthropic, and the tool is accessible from within Claude itself. Anthropic offers it as part of its stated commitment to user safety across its products, alongside additional reporting options linked from the Claude Help Center.